Code Review is a Claude Code feature that Anthropic introduced on March 9, 2026. It dispatches a team of agents on every pull request (PR), and those agents find bugs, verify them and rank them before the code reaches production. Anthropic describes the feature as built for depth rather than speed, with the aim of catching the bugs that a skim of a PR misses.